A community radio volunteer runs panel discussions in a custom Zoom video session and wants listeners to watch on YouTube as they happen. His Linux program is written in C++ with the Zoom Video SDK.

The SDK can send a session to RTMP endpoints, YouTube among them. The interface for this is `IZoomVideoSDKLiveStreamHelper`, which `getLiveStreamHelper()` returns. As the Zoom plugin's video-sdk/linux skill shows, he first checks `canStartLiveStream()`, and only after it returns `ZoomVideoSDKErrors_Success` does he call `startLiveStream()`. That call takes three strings in order: the RTMP URL, the stream key and the broadcast URL.

```cpp
IZoomVideoSDKLiveStreamHelper* ls = video_sdk_obj->getLiveStreamHelper();
if (ls->canStartLiveStream() == ZoomVideoSDKErrors_Success) {
    ls->startLiveStream("rtmp://...", "stream-key", "broadcast-url");
}
```

He replaces the three placeholder strings with his own values.